**Mid-conversation tool changes and retries on Claude Sonnet 5**

Changing tools partway through a conversation is a beta capability that Claude Sonnet 5.6 supports and Claude Sonnet 5 does not accept. An agent that relies on such changes has a request that Claude Sonnet 5 can't take over after a refusal. The case illustrates a general rule: whichever model is to retry a request refused by Claude Sonnet 5.6 has to accept that request too. This requirement belongs to server-side fallback, the beta feature that runs retries on the server on supporting platforms.